**New to this. The Claude API's federation calls want an `org:admin` OAuth token. Where do I actually get one?**

There are two ways to obtain it. The first is to log in with the `ant` command and request the scope explicitly:

```
ant auth login --scope org:admin
```

The second is to get the token from a workload identity federation rule. Either route satisfies the requirement on the Claude API's Federation endpoints, meaning the calls that manage federation issuers, federation rules and the workspaces attached to those rules. An Admin API key is not a third option, since those endpoints do not accept it.